**Getting help text or the version from the MCP Inspector**

To read the CLI client's help in the MCP (Model Context Protocol) Inspector, include the mode flag: `mcp-inspector --cli --help`. Leaving the mode flag off shows only the launcher's help, after which the program exits. The short form is `-h`.

The Inspector version is always printed by a client, never by the launcher, even though the launcher's help lists the option. `mcp-inspector -V` goes through the default web client and `mcp-inspector --cli -V` goes through the CLI. The long form of that flag is `--version`.